**I added `view=full` to my list call so I'd get the text of every memory, and now each page stops at 20. Did I break something?**

Nothing is broken; that cap is documented. On the Claude API's beta memory endpoints, a list operation that uses `view=full` returns at most 20 items per page. The `view` query parameter sets whether each `memory` or `memory_version` includes its `content`, and lists default to `basic`, which leaves the content out. So asking a list for full text means reading it in pages of 20 or fewer. If you need the text of one particular memory, Retrieve a Memory fetches it by ID and includes `content` by default.